**Two things I can't verify from my logs: whether Claude really invokes my tools from its script, and whether follow-up requests land in the same sandbox. What should I look at?**

Look at the `caller` field for the first question and at container IDs for the second. In programmatic tool calling on the Claude API, which requires the code execution tool at `code_execution_20260120` or later, the `caller` field confirms whether a tool call was programmatic, meaning that Claude's code issued it.

Monitoring container IDs across requests shows whether containers are being reused properly. Reuse matters for related requests because it maintains state, so a new ID where you expected the previous one points to a reuse problem in your integration.